Two numbers disagree at a bicycle manufacturer. The finance lead reads Claude spend for a cost center in claude.ai, while the developer's warehouse report, built only on the labels attached to projects, shows a different total.

What the finance lead sees is the spend by project or tag page, at `https://claude.ai/admin-settings/usage/projects` under **Organization settings** in claude.ai. Grouping it by a tag key, a category such as `cost_code`, gives Claude Enterprise totals for each value, such as `CC-4410`. Those totals include tags on chats and sessions in addition to project tags, which is a first difference to check.

An organization's own systems can get usage and cost by project tag too, and can include chat and session tags in their reports. Including them brings the warehouse report's coverage in line with the page. A recent tag change can also take some hours to reach reports. The Admin API for project tags is in beta for eligible organizations.